A custom role in a Claude Enterprise organization can list a feature as granted and still give members nothing if that feature is turned off for the whole organization. Custom roles decide who gets access only after the feature is enabled organization-wide. An Owner or Primary Owner controls that main switch, which is known as the organization-level setting or organization-level toggle.